**Q: What's a "case" in an eval? Just the input?**

It is the input plus the answer you expect for it. In an eval, a test that models take, each model runs your prompt on every input, and grading every case gives you a score.

Claude Academy's Introduction to Evals course shows this with Meridian, a fictional engineering consultancy whose prompt extracts three fields from monthly project reports. One case is report r032 together with its expected answers: `project_id` is `MER-2524`, `schedule_status` is `delayed`, and `top_risk` is a sentence about the gas company's utility relocation running four weeks behind its committed schedule. The report alone would be only an input.